Each night a data analyst's script has an agent summarize a reporting project. She has been saving whatever text Claude printed last and guessing from its wording whether the job finished, with no record of what it cost.

The Claude Agent SDK provides a dedicated message for this purpose. `ResultMessage` marks the end of the agent loop and carries the final text result, token usage, cost and session ID. Its `subtype` and `is_error` fields reveal whether the task succeeded, failed or hit a limit, so she should read both.

```python
from claude_agent_sdk import query, ResultMessage

async def main():
    async for message in query(prompt="Summarize this project"):
        if isinstance(message, ResultMessage):
            print(message.subtype, message.is_error)
```

In TypeScript the equivalent test is `message.type === "result"`. A few system events may still follow this message, so her loop should run until the stream ends instead of breaking.